**Help desk here. Ticket says "search can't find my new chat" in a Claude Enterprise org with a customer-managed key. What do I check?**

Compare two dates: when the content was added and when the customer-managed encryption key (CMEK) was added. Two matches point to a possible cause:

- The content was added on the same day as the key.
- The key was added before December 10, 2026, and the content was added between key setup and that date.

Content in either group might be missing from search only until it's next updated. Also confirm that the item isn't a Cowork session in the cloud, because those sessions aren't indexed and search matches only their titles.